**One set of skills, several surfaces**

Skills give Claude specialized knowledge and workflows. Once you enable a skill in your Claude settings, it is also available in two other places: the Microsoft 365 add-ins and Claude Code.

In Microsoft 365, enabled skills appear in the Claude for Excel, PowerPoint, Word, and Outlook add-ins. No separate invocation is needed there. You describe the task in ordinary language, and Claude recognizes when a skill is relevant and applies it. To choose one yourself, type / in the add-in's sidebar, which lists the available skills, and pick an entry such as /debug or /deck-check.

A skill does not necessarily produce identical output everywhere, because Claude adapts it to the surface where it is running. A research skill may yield a Word document in Cowork but detailed data breakdowns in Excel, and certain skills may suit one surface better than the others. When you let Claude work across apps, Claude can orchestrate a different app in order to apply the skill.

Claude Code, used in the terminal, loads the same enabled skills, including those you created or turned on and those an owner provisioned for your organization. This requires Claude Code v2.1.273 or later and a sign-in with the same Claude account. Skills do not sync if Claude Code is signed in with an API key or runs on a cloud provider such as Amazon Bedrock.

To see what arrived, run this command inside Claude Code:

```
/skills
```

Skills that came from your Claude account are listed under "claude.ai sync."